Two kinds of grading, model-based and code-based, each get their own lesson in the Claude Academy course "Claude with Amazon Bedrock". They come after lessons that introduce prompt evaluation, lay out a typical eval (evaluation) workflow, generate test datasets and run the eval. A learner looking for any of these six lessons will find them under the heading "Prompt evaluations", which follows the part on working with the API.